A colleague told Marcus, a high school history teacher, that he could link Claude to his calendar and teach it his lesson-plan format. Marcus assumed these would be set up in two unrelated places and wasn't sure where to look for either.

Claude keeps them together. MCP connectors (access to a tool or data source), skills (instructions for doing a task your way), and plugins (packages that bundle skills, connectors, commands, and agents) are all added from one sidebar entry. In claude.ai or the Claude desktop app, Marcus opens **Customize** in the sidebar, which is also at https://claude.ai/customize.

If his sidebar has no **Customize** entry and shows **Plugins** instead, he uses **Plugins**. That entry serves the same purpose, so he adds connectors and skills from it as well as plugins.